An operations manager has written dozens of procedure folders for Claude, covering reports, templates and spreadsheets. He worries that having them all available will crowd out room for the actual task.

Those folders are Skills, and Anthropic's "Skills explained" guide says they use progressive disclosure, meaning content loads in stages. Claude first scans Skill metadata, the descriptions and summaries, to identify relevant matches; the guide puts this metadata at about 100 tokens. If a Skill matches, Claude loads its full instructions, which the guide sizes at under 5k tokens. Executable code and reference files load last, and only when needed.

Anthropic says this architecture lets many Skills be available without overwhelming Claude's context window. For the manager, a spreadsheet Skill's full instructions and scripts stay unloaded while Claude works on an unrelated task.